**Q: Our alerting routes Safety Cases API storage errors to either the key team or the bucket team. Who gets `customer_storage_refusal_unattributed`?**

Route it to both. This code arrives in `error.details.error_code` with a 400 error on a request to read a flagged message. It says that either your customer-managed key or your bucket refused the read, and that Anthropic can't determine which one did.

That sets it apart from the two codes that name a single cause: `cmek_key_disabled` for the key and `storage_bucket_unreadable` for the bucket. With the unattributed code, have the key and the bucket checked, fix what's wrong, and try the read again. Contact your Anthropic account team if the error continues.